**Checklist for killing a bad sandbox on a self-hosted Claude Managed Agents server?**

Pause the session's own agent first. Three steps follow, in this order:

1. Stop the sandbox itself, with the session's ID in the command.
2. Force-stop the session's work item, which is the session's entry in the environment's queue.
3. Revoke and replace each credential that the sandbox was able to read.

When the stop command in step 1 matches nothing, don't assume the sandbox is gone. Verify the session ID, and confirm that you're pointed at the right Docker host or Kubernetes namespace. Kubernetes adds one more job: if the session has a pod showing `Terminating`, stop that pod as well, since its code can still be running.